**The two parts of a thinking block**

A thinking block, the content block through which the Claude Messages API returns Claude's pre-answer reasoning, has one part for people and one part for Claude. The readable part holds either a summary of the reasoning or no text; the raw thinking never appears in it. The second part is the signature, an encrypted copy of the full thinking. Because the signature carries the complete reasoning, Claude can pick that reasoning up in a later turn of the conversation.